**Inputs to the SEP-2663 redesign**

SEP-2663 (created 2026-04-27) redesigns Model Context Protocol tasks based on implementation feedback since the `2025-11-25` release and on five base protocol changes in the `2026-06-30` specification:

- SEP-2260: Require Server requests to be associated with a Client request
- SEP-2322: Multi Round-Trip Requests
- SEP-2243: HTTP Header Standardization for Streamable HTTP Transport
- SEP-2567: Sessionless MCP via Explicit State Handles
- SEP-2575: Make MCP Stateless

SEP-2663 is kept as a record of the accepted design, and the current MCP specification is authoritative.